When a member's Mac account lacked write access to the app or to its folder, the Claude Science desktop app in its own window skipped background update checks. Updating was still possible by hand, provided an administrator's password was entered when macOS requested it for the installation. The member started this from **Claude Science > Check for App Updates…**. The desktop app has since closed, and Claude Science is in Claude.